**Briefing: Claude 3D Builds enters beta**

**Announcement.** On Dec 21, 2026, Anthropic published a Claude changelog entry titled "Introducing Claude 3D Builds, now in beta." The entry carried the Beta label, named Claude as the product, and listed the account type as Individual.

**The feature.** Claude 3D Builds turns a person's account of a physical object into a 3D model. In Anthropic's words: "Describe an object you want to make, and Claude designs a 3D model you can refine, test, and build." The entry groups the work under three headings, which are "Design it," "Try it," and "Build it."

**Availability.** As announced, the beta covers three plans: Pro, Max, and Ultra. Subscribers on those plans can reach Claude 3D Builds on the web, in the Claude desktop app, and on iOS and Android.

**Entry points.** Anthropic gives two ways to begin. The first is to ask Claude, inside a chat, to use 3D Builds. The second goes through the sidebar, where the user opens either Your library or Artifacts, selects +, and then chooses 3D Builds.

**Further reading.** The changelog entry directs readers who want more detail to an article in the Help Center.